Error messages count as behavior that the Python and TypeScript versions of toml 0.10.2 must share, so the encoder's `ValueError` and `TypeError` become `Error` and `TypeError` whose text matches byte for byte. One nearby difference is tolerated: `dump_value` writes "null" instead of Python's "None", and the parity comparison normalizes it. Omitting a `null` from an inline table is not allowed. Items 7 and 8 of amendment A2 in `examples/run1-toml/RULEBOOK.md`, from anthropics/code-migration-kit-with-claude-code, record these decisions.